**I looked for `tool_runner` under `client.messages` in the Anthropic Python SDK. Is that the right path, and what do I pass it?**

Look in the beta namespace: the call is `client.beta.messages.tool_runner(...)`. The tool runner is the helper that handles Claude's tool calls automatically. Give it `max_tokens`, `model`, `messages` and `tools`, placing a function decorated with `@beta_tool` straight into the `tools` list:

```python
from anthropic import Anthropic, beta_tool

client = Anthropic()

@beta_tool
def get_weather(location: str) -> str:
    """Get the weather for a given location."""
    return "Sunny"

runner = client.beta.messages.tool_runner(
    max_tokens=1024,
    model="claude-opus-5-6",
    tools=[get_weather],
    messages=[{"role": "user", "content": "What is the weather in SF?"}],
)
```